The maintenance role is the role through which Anthropic deletes objects under `slab/` and `media/` in a customer-owned Amazon S3 bucket for Enterprise Frontier Safeguards (EFS, in beta) on Claude Platform. An object under `slab/` is deleted only after everything in it is past its retention period. Where a bucket uses `safeguards-data/`, the rules for deleting objects and protecting object versions cover the same prefixes under `safeguards-data/`.